**Q: We're a two-person team with no ops help. Can Claude edit files and run scripts for us without us building a sandbox first?**

Claude Managed Agents, in beta, is meant for that situation. It suits teams that want minimal infrastructure, because you do not build the agent loop, the sandbox, the runtime or the tool execution layer. You get a fully managed environment in which Claude can securely read files, run commands, browse the web and run code. Your part is to define an agent, configure an environment, start a session and send events. The alternative is the Messages API, which gives direct model access to developers who want to build their own agent loop.